**Q: Does Claude have to call a tool to learn which folders my MCP server can reach, or is there another way?**

A tool call is one of two options. In the Model Context Protocol (MCP), the approved local files and folders are called roots, and you can provide them through tools or inject them directly into prompts. Claude Academy's video conversion example takes the tool route: Claude calls `list_roots` to see which directories it can access, then uses `read_dir` to find the file. Enforcing the limits is a separate job that stays with the server developer, because the MCP SDK doesn't enforce root restrictions automatically.